A climbing gym's route-rotation planner decides that its agent has finished after thirty quiet seconds. Slow jobs get cut short and quick ones waste time. Claude Managed Agents signals the exit conditions in the event stream itself, so no timer is needed. In TypeScript:

```ts
for await (const event of stream) {
  handle(event)
  if (event.type === 'session.status_terminated') break
  if (event.type === 'session.status_idle') {
    if (event.stop_reason.type === 'requires_action') continue
    break
  }
}
```

`handle` is the application's own function, and it runs first, so even the final event is processed. `session.status_terminated` ends the loop. An idle with `requires_action` means the agent awaits a tool confirmation or custom tool result, so the loop continues. Any other idle breaks: `end_turn`, `retries_exhausted` or `budget_reached`. On a self-hosted sandbox, a `requires_action` idle with nothing pending signals a failed worker and should be surfaced instead of continued forever.